# How to confirm that a fallback credit was applied

Fallback credit is a beta feature of the Claude Messages API. When a supported model refuses a request, the refusal can carry a token in `stop_details.fallback_credit_token`, and a retry on another model that presents this token avoids paying the cache-write price for content that the first model read from its cache. The feature matters only when your own code performs the retry, and Managed Agents doesn't offer it.

**1. Send the retry correctly.** Include the `fallback-credit-2026-07-01` beta header on both the first request and the retry, and copy the refusal's token into the retry's `fallback_credit_token` parameter.

**2. Read the status.** Look at `usage.fallback_credit` on the retry's response. A credit that went through reports the status type `redeemed`:

```json
{
  "usage": {
    "input_tokens": 32,
    "cache_creation_input_tokens": 0,
    "cache_read_input_tokens": 100000,
    "output_tokens": 264,
    "fallback_credit": { "status": { "type": "redeemed" } }
  }
}
```

**3. Compare the cache counters.** Redemption shifts the credited tokens out of `cache_creation_input_tokens` and into `cache_read_input_tokens`. In the response above, 100,000 tokens were credited, so the write counter shows 0 and the read counter shows 100000.

**4. Set expectations for the size of the saving.** Only the tokens that the refused request read from the prompt cache are eligible. The 32 uncached input tokens and the 264 output tokens in this response are billed as usual, and so is the refusal itself.